**Rendering API reference docs in a Redocly project**

Adding API reference docs to a Redocly project, or changing them, raises several questions: how an OpenAPI, AsyncAPI, GraphQL or SOAP (WSDL) description is rendered, which URL it gets, where it sits in the sidebar or navbar, and how code samples are handled. For Claude users, these topics fall under `redocly-api-docs`, a skill in the Redocly plugin on the Claude marketplace.